The Paybooc plugin for Claude is meant, according to its marketplace listing, for moments when a person is shopping for a product and asks a question about cost or savings. The listing names these topics: the lowest price, the current price, price comparisons, value for money, discounts, sales, hot deals, coupons, cashback, rewards, and how to buy the item cheaper.